**`authentication_error` and where its reason is recorded**

`authentication_error`, returned with status `401`, is how Claude Platform denies a Workload Identity Federation token exchange. Its message is always `Authentication failed`, and it is opaque on purpose. Look first at the authentication history page in the Claude Console (https://platform.claude.com/keys/workload-identity?tab=history). For recent attempts it shows the issuer and rule Anthropic evaluated, the JWT claims it inspected, and which validation step failed.